**I figured the root Claude Approvals policy is a minimum that subdirectory policies can only tighten. True?**

That's a mistaken assumption. In Claude Approvals the nearest policy file decides, and it's allowed to ask for less than the root `.claude/approvals.yml` does.

A parent has two tools for keeping a say. Rules marked `nested: inherit` still count even when a nearer policy file decides. The starter policy uses this so that, once enforced, its `.claude` rule stays in force in subdirectories that have their own policy file:

```yaml
  - purpose: "A change in a .claude folder takes two people."
    paths: ["**/.claude/**"]
    nested: inherit
    verdict: { claude: comments, seats: 2 }
```

The other tool is `nested: bypass`, with which a parent policy file can bypass the nearer one.